**When messages to a Claude sign-in user might not arrive**

Mail sent to the address obtained through the sign-in with Claude beta doesn't always get delivered. One sign of this risk is a domain of `privaterelay.appleid.com` or `private.icloud.com`, which marks an Apple relay address. Such a value can turn up in the ID token's `email` claim. An app that needs to reach the person should request a contact address from them directly.